The chart supplies its own digests, and a Helm install of the MCP tunnel stack in Claude Enterprise can go on using them after you copy the images to your registry. To get that result, give `gateway.image` and `tunnel.client.image` a `repository` and nothing else. The rule changes if you built the images for a forward proxy, in which case each of those two blocks needs `digest` as well.

```yaml
tunnel:
  client:
    image:
      repository: <your tunnel client image repository>
```